**Q: I came across something called XO Medtech in the Claude marketplace. What does it actually do?**

XO Medtech is a plugin listed in the Claude marketplace, and it lets you work your XO Medtech campaigns from your AI assistant. Its listing names five kinds of work. You can plan outreach, draft messages in your own voice, run the daily to-do list, send approved contacts to your CRM, and check campaign health.

The plugin bundles one connector, named Xo, along with five skills that line up with those jobs. One skill plans outreach, one drafts in your voice, one handles the day's to-do list, one pushes approved contacts to the CRM, and one reports on how campaigns are doing.